An NVIDIA GPU in a Windows PC can serve Claude Science in two ways. Connecting to WSL (Windows Subsystem for Linux) also suits large files and large jobs. Turning on **Run directly on this PC** also opens up Windows software and all cores, but files get less protection than in the default virtual machine, and those in added folders can be permanently deleted. Direct running requires Windows 11 24H2 or later with the November 2026 update and Claude desktop app 19.28495 or later. On Arm, it requires the Arm version 19.39161 or later, without Windows 11 26H1 support yet. Team and Enterprise plans need an Owner's permission.